A market research firm wants an agent that works through an assignment with a ready set of tools, plus one function that queries the firm's survey database. The developer's prototype uses the Messages API with Claude Opus 5.6 (`claude-opus-5-6`). There her code assembles the `tools` list, runs each `tool_use` request for her function, and sends back a `tool_result`.

Claude Managed Agents on Claude Platform suits the goal. It provides a built-in toolset that Claude uses autonomously within a session, so the general-purpose tools come with the product. The survey function is a custom tool, meaning one that the firm supplies itself. Managed Agents has its own way to add custom tools, so she follows the Managed Agents Tools guidance for that function and for the toolset's contents, rather than assuming that her Messages API setup carries over unchanged.